The cookbook-audit style guide in anthropics/claude-cookbooks gives a notebook's introduction a structure with suggested lengths. It opens with a hook that presents the problem in 1-2 sentences. Next come 1-2 sentences on why the problem matters. After that, 2-4 bullet points serve as learning objectives and say what the reader will be able to do. A final, optional element is one sentence on what the notebook unlocks in broader applications.